`pipeline_tokens` is the Python dictionary that holds running token totals in the Skills reporting pipeline of the Claude Cookbook notebook "Claude Skills for financial applications" (October 15, 2025). Both counters start at zero. After every step, the code adds `usage.input_tokens` and `usage.output_tokens` from that step's API response. Each call to the notebook's `create_skills_message` helper in the pipeline passes `show_token_usage=False`.

```python
pipeline_tokens = {"input": 0, "output": 0}
# after the Excel step
pipeline_tokens["input"] += excel_response.usage.input_tokens
pipeline_tokens["output"] += excel_response.usage.output_tokens
```